Léa is porting a recipe browser from her website into Claude. The page is full of relative links to photos and stylesheets, and her plan is to avoid editing them by pointing the document's base address at her CDN.

That shortcut won't work for an MCP App, the interactive interface Claude shows in a conversation. If the app sets `baseUriDomains` in `_meta.ui.csp`, Claude ignores it and keeps the base URI on the app's own origin.

What Léa can do is declare the CDN as a place the app loads files from. `resourceDomains` allows scripts, styles, images, fonts, media, and web workers from the origins it lists:

```json
{
  "_meta": {
    "ui": {
      "csp": {
        "resourceDomains": ["https://cdn.example.com"]
      }
    }
  }
}
```

The base URI stays on her app's origin either way.